**Q: How can my code tell that Claude wants to use the text editor tool instead of just answering?**

Check `stop_reason` on the Messages API response. It is `"tool_use"` when Claude calls the text editor tool (`str_replace_based_edit_tool`). The `content` array then includes a block of type `tool_use` with an `id`, the tool's `name`, and an `input` holding the command. A text block can come first, so search by type instead of taking the first element. This excerpt shows such a response from `claude-opus-5-6`, with the text shortened:

```json
{
  "model": "claude-opus-5-6",
  "stop_reason": "tool_use",
  "content": [
    {"type": "text", "text": "First, let me take a look at the file to identify the issue."},
    {
      "type": "tool_use",
      "id": "toolu_01AbCdEfGhIjKlMnOpQrStU",
      "name": "str_replace_based_edit_tool",
      "input": {"command": "view", "path": "primes.py"}
    }
  ]
}
```